**Handover memo to an engineer taking over a Claude Managed Agents deployment**

You are inheriting agents that run on Claude Managed Agents, and four points explain most of what you will see.

First, look at each agent's `tools` array to learn what it can do. The platform supplies built-in tools, such as `bash` for shell commands and `grep` for regex search, and Claude is able to call them on its own during a session. Availability is the developer's decision, made in the agent configuration.

Second, the feature is a beta, identified by the header `managed-agents-2026-04-01`. That status applies on all three supported platforms, which are the Claude API, Claude Platform on AWS and Amazon Bedrock. Check the platform before investigating a missing web tool, since web fetch and web search are absent on Amazon Bedrock. An agent on Bedrock can still search the web by using AWS's Web Search Tool through Amazon Bedrock AgentCore Gateway.

Third, find out whether a session uses async tools before reading its activity. In such a session the agent's tool calls are made from scripts, and several scripts can use the shell.

Fourth, sessions hold state. A session's transcript persists until you delete it, so removing old transcripts is your action to take. Claude Managed Agents is also not eligible for zero data retention (ZDR), with self-hosted Managed Agents under Legacy ZDR as the exception.